The admin dashboard of a coworking space's member board expects three values for every post: whether it broke a rule, which rules, and why. Clean posts are the awkward case, because the prompt asks Claude to explain only violations.

Anthropic's Python content moderation example `moderate_message` handles this by always returning the same three values. With `assessment` as the dictionary parsed from Claude's JSON reply:

```python
contains_violation = assessment["violation"]

violated_categories = assessment.get("categories", []) if contains_violation else []
explanation = assessment.get("explanation") if contains_violation else None

return contains_violation, violated_categories, explanation
```

The code reads `assessment["violation"]` directly. It calls `assessment.get("categories", [])` and `assessment.get("explanation")` only when there is a violation. Otherwise the categories fall back to an empty list and the explanation to `None`. The dashboard therefore receives the flag, a list and either text or `None` for each post.